Don't collect a turn's tab changes and report them all on the final result. When Claude issues several calls to the Claude API's browser use tool (`browser_toolset_20260801`) in one turn, a change is reported on the result of the call during which it happened. Duplicates are no reason to skip a tab-management result either: a successful `new_tab`, `switch_tab`, `close_tab` or `list_tabs` call needs a report even if identical state appeared earlier in the turn. In each case the report is a `browser_state` block.